# Choosing hosts and ports for a Claude Tag Bundle Domain

A Bundle Domain allows or blocks requests in the sessions that can use a Claude Tag Bundle. You add one with the beta Claude API call `POST /v1/organizations/claude_tag/bundles/{bundle_id}/domains`. This guide helps you fill in `match.hosts` and `match.ports`.

| You want to cover | Send in `hosts` | Note |
|---|---|---|
| One host | `["example.com"]` | A plain hostname. |
| The hosts under a domain | `["*.example.com"]` | Leaves out `example.com` itself. |
| A domain and the hosts under it | `["example.com", "*.example.com"]` | Both entries are needed. |
| Every host | `["*"]` | Allow rules only, with no other entries. |

**Can one rule block everything?** Not with `*`. That entry cannot appear in a block, and it cannot share the list with other hosts.

**Which ports are covered?** That depends on the action. If you omit `ports`, an allow covers `[443]`, while a block takes null and therefore covers every port. An allow cannot have null ports, so it needs explicit numbers for anything other than 443, even when `hosts` is `["*"]`.

**Will a block stop all traffic to the host?** Check two exceptions before relying on it. In an Anthropic-hosted environment, the rule has no effect on Claude's fetch tool or on API requests and Git operations on GitHub. In addition, a Bundle that is attached closer to the channel is able to override the block.